Claude Platform on AWS limits each Usage and Cost Analytics API request to the workspaces of a single region. One read of `GET /v1/organizations/analytics/usage` or `GET /v1/organizations/analytics/cost` is therefore only part of the picture when an application's code uses several regions. Building the full profile means listing the regions that the code uses, sending the query to each of them, and summing what comes back.